A patent research tool already has its own job queue with custom retry rules. When Claude Opus 5.6 returns `stop_reason: "refusal"`, the queue resubmits the request to an earlier Opus model. The developer wants to keep this logic in her own code and asks what Claude Platform offers for that arrangement.

Fallback credit is the feature for retries that a developer writes herself. It is in beta, and for requests refused by Claude Opus 5.6 it applies to three models: Claude Opus 5.5, Claude Opus 5, and Claude Opus 4.8. She should point the queue's retry at one of these, for example `claude-opus-5-5`.

They are the same three models that server-side fallback can use. That separate beta feature, available on the platforms that support it, performs the retry in place of application code.